During a cleanup, a platform engineer at a veterinary supplier archives several old resources. The next morning one recurring job has stopped for good, and another shows a failure and is on hold. He wants to know why they reacted differently.

Scheduled deployments in Claude Managed Agents respond automatically to what was removed. If the deployment's own agent is archived or deleted, the deployment auto-archives, and archiving is terminal. That is what happened to the first job.

The second job lost a dependency instead. When a subagent is archived, or the environment or a vault (credential store) that the deployment needs, the next run is recorded as failed and the deployment auto-pauses so that it can be fixed and resumed. He repairs the missing piece and unpauses, and the schedule picks up from the next occurrence with no backfill.